Not every request that involves a memory store switches beta headers in Claude Managed Agents (beta). The switch to `agent-memory-2026-07-22` happens on memory store endpoints. Connecting a store to a session is handled as a session call, so a developer writing raw HTTP sends it with the header that sessions use, `managed-agents-2026-04-01`. In the Anthropic SDK, `client.beta.sessions.*` calls receive that value automatically.